Knowing when a meeting has been joined, has ended or has failed takes one callback in the Zoom Meeting SDK. Of the nine methods that the IMeetingServiceEvent interface requires on Windows, it is the only one most apps care about, according to the Zoom plugin's implementation guide. The method is `onMeetingStatusChanged(MeetingStatus status, int iResult)`, called on changes in meeting status.